An investor relations associate named Devon has three questions waiting on a Monday morning. One partner wants a picture of a whole fund, another is asking about a single company the firm backed, and a third needs details on one of the people who put money into the fund. The firm's data lives in Hanover Park.

The Hanover Park plugin for Claude covers all three levels. It lets users view and work with their investment data across funds, specific companies and LPs, meaning limited partners. Once the plugin connects Claude with the firm's Hanover Park data, Devon can take the fund question, the company question and the LP question to the same place. The plugin's tools include `get_fund_performance`, `get_portfolio_company` and `get_investor`, along with `list_portfolio_companies` and `list_investors`.